**Is the LawY plugin for Claude read-only? I assumed it could only look at documents.**

No, it can change things as well. According to its Claude marketplace listing, the LawY MCP server lets you read, write and move documents within your LawY matters, all from Claude. The tool list reflects those three abilities. For reading there are `read_document_text` and `read_original_document`. For writing there are tools such as `add_document` and `update_existing_document`. For moving, there is `move_document`. So Claude, working through the LawY plugin, can open a document in one of your legal matters, put a new one in, update one that exists or move one.